What happens to past usage when a claude.ai project moves from `team` `research` to `team` `legal`? Usage that occurred while the project had `research` counts toward `research`, and usage that occurs once it has `legal` counts toward `legal`. The value in place at the time of the usage is the one that matters. This rule applies to project tags, the beta labels that Claude Enterprise reports use to group usage and cost.